Someone proficient in Python, with a basic grasp of handling JSON data, meets the skill requirements of Claude Academy's course on using Claude models through Google Cloud's Agent Platform. That person also needs a Google Cloud account with access to the Agent Platform, plus a Claude API key. Having all four satisfies the prerequisites for "Claude on Google Cloud".